**Invocation metrics disappear from a Claude stream on Bedrock**

A Python service that streams Claude responses through Bedrock and records invocation metrics from the stream loses those metrics after moving to `anthropic` 1.x. The cause is a change in how the SDK treats event types it does not recognize: they are now skipped rather than handed to the caller. The metrics travelled in one such event, the `amazon-bedrock-invocationMetrics` frame. A project that consumes that frame should flag the loss as a decision for its owner during the upgrade.